**The Atlassian Connector in the Claude Marketplace**

Among the plugins in the Claude marketplace is one named Atlassian, found at claude.com/marketplace/plugins/atlassian-connector. Its purpose, in the listing's words, is to "Search, read and update Jira, Confluence, Bitbucket, Loom and other Atlassian apps with your existing Atlassian permissions." A person who adds it to Claude works with those apps under the same access they already hold in Atlassian.

The connector is Atlassian's Rovo MCP Server. The listing describes this server as providing secure, permission-aware access to Jira, Confluence, Loom, Bitbucket and more, and names three kinds of work that it supports: summarization, creation and multi-step actions. The listing also says that the server helps teams tap into structured enterprise knowledge wherever they work, that it preserves data privacy while doing so, and that it draws on the Teamwork Graph, which it calls Atlassian's "open, interoperable" foundation.

Tools reach Claude in two layers. The first layer is a core set that Claude sees directly, and it covers five areas: Jira, Confluence, Loom, Rovo Search and the Teamwork Graph. The second layer holds additional tools that Claude can discover on demand, and it covers Bitbucket, Goals, Projects, Teams, Focus and Talent. Bitbucket therefore appears in the connector's headline description but belongs to the on-demand group rather than the core set, while Jira, Confluence and Loom tools are visible to Claude directly.